**`onFailure: "block"` on Claude Code hooks**

`onFailure: "block"` is an option you add to a Claude Code hook so that a crash or timeout of the hook also stops the action it guards. It applies on events such as `PreToolUse`, which fires before a tool call, and it is meant for hooks that enforce a rule (`command`, `http` or `mcp_tool` hooks). With a hook that scans commits for secrets, for example, the option blocks the commit while the scanner is down instead of letting it through unscanned.